Out of habit, Oluwaseun starts typing `https://` when he names the workshop agenda on his company's MCP server. The agenda sits in the company's booking system, and apps get it only by going through the MCP server.

He is naming an MCP resource, which is data a person can attach to a message, and its address is called a URI. The MCP specification says that address should begin with something other than `https://`, with one exception: when an app could fetch the data directly from the web without the MCP server. His agenda doesn't meet that exception, so he picks a prefix that describes the data, `agenda://`. With version 2 of the MCP Python SDK, the line above his function reads:

```python
@mcp.resource("agenda://spring-workshop", mime_type="text/markdown")
```